**Q: I heard there's a Claude skill that writes clinical trial protocols. What do I give it, and what do I get back?**

You're thinking of the Clinical Trial Protocol Draft Generation demo skill for Claude. Its input is the initial documentation you have about a new medical device or an investigational drug. The skill digests that material and, following regulatory guidelines, generates an initial draft of a clinical trial protocol for a phase 2 or phase 3 trial. The output is a first draft. The skill itself is a sample, intended as a starting point that you customize for your own use cases, so read its README.md file before you use it.